A training coordinator at an enterprise software firm runs a long ramp-up program for new developers. She wants a point of comparison from a team that works with AI on nearly everything.

Fiona Fung, Director of Engineering for Claude Code and Claude Cowork, reported two results from the Claude Code team at Code w/ Claude SF 2026. Onboarding was much faster than a year earlier, she said, and engineers shipped real code within their first week. She also said that by default every commit on the team was Claude-assisted, adding, "I don't think I've seen a non-Claude-assisted commit in the last four months." Fung gave these as her team's readings on two of the three numbers she advised leaders to track, onboarding ramp time and Claude-assisted commits. The third was pull request cycle time. She cautioned against confusing throughput with success.